Cascade, the AI coding agent from Windsurf, relies on Claude for part of its reasoning and planning. Anshul Ramachandran of Windsurf put it this way in Anthropic's case study, which gives no Claude model version: "Claude powers some of the reasoning and planning parts of Cascade. When a developer is working, Claude looks at everything that's happened in their session and figures out the best next steps, maintaining that full context throughout the conversation."